`ContentBlockUnion` is the type of every item in `resp.Content`, the list of content blocks in a response from the Claude Go SDK. It is a flattened struct, so code obtains the real variant by calling `block.AsAny()`. The result works with a type assertion or with a type switch. This loop asserts `anthropic.TextBlock` and prints only the text:

```go
for _, block := range resp.Content {
    if text, ok := block.AsAny().(anthropic.TextBlock); ok {
        fmt.Println(text.Text)
    }
}
```